`client.Messages.NewStreaming` is the Anthropic Go SDK method for receiving a Claude response as a stream of events. It takes a context and `anthropic.MessageNewParams` and returns a stream. `stream.Next()` advances the loop, `stream.Current()` returns the event, and `stream.Err()` reports any failure once the loop has ended.

```go
stream := client.Messages.NewStreaming(context.TODO(), anthropic.MessageNewParams{
	Model:     anthropic.ModelClaudeOpus5_6,
	MaxTokens: 1024,
	Messages: []anthropic.MessageParam{
		anthropic.NewUserMessage(anthropic.NewTextBlock("What is a quaternion?")),
	},
})
for stream.Next() {
	event := stream.Current()
	fmt.Printf("%+v\n", event)
}
if stream.Err() != nil {
	panic(stream.Err())
}
```